A dedicated `admin` profile in the `ant` CLI holds the interactive `org:admin` OAuth token for Anthropic's Admin API, which keeps routine commands from running with elevated access. Setup takes three commands. The first shows the active profile, marked `*`, which is worth noting for later. The second logs in. The third sets the base URL explicitly, because a profile that already exists keeps the base URL of its first login.

```bash
ant profile list
ant auth login --profile admin --scope "org:admin" --base-url https://api.anthropic.com
ant profile set base_url https://api.anthropic.com --profile admin
```